**Q: I'm nervous about the GKE recovery reinstall of `cma-sandboxes`. Won't it wipe my sandboxes and their disks? And since it's a fresh install, I figured I'd tidy up my egress settings at the same time.**

It wipes neither. The recovery, used when GKE removed the `v1alpha1` Agent Sandbox API before a Claude Managed Agents sandbox release moved to `v1beta1`, deletes only these things before `helm install` runs over the remaining objects:

```sh
kubectl -n cma delete sandboxtemplate,sandboxwarmpool cma-sandbox --ignore-not-found
kubectl -n cma delete secret -l owner=helm,name=cma
```

Those are the two objects Helm cannot update, the SandboxTemplate and the SandboxWarmPool, plus Helm's history of the release. No sandbox, volume or network policy is deleted.

Skip the tidying, though. Remove `gke.sandboxAPIVersion` from the settings file, and keep every other `egress` and `gke` setting as the release has it. This install removes no policy that different settings would drop, so such a policy would stay in place.